`user.tool_confirmation` with `result: 'allow'` grants permission for a tool call in Claude Managed Agents, but for a custom tool it does not execute anything. A custom tool is one the client runs, and its calls arrive as `agent.custom_tool_use` events. After allowing such a call, the client still has to run the tool itself.